The Linked billing button of Claude Platform OAuth (beta) has exactly one phrase: "Link your Claude organization". It differs here from the other Claude button, the sign-in button, for which a developer chooses among six phrases such as "Sign in with Claude" and "Continue with Claude". The two buttons share a design, but only the sign-in button comes with a choice of wording.